**`The connection dropped while downloading the update`**

`The connection dropped while downloading the update` is printed when the connection to the download server closes while `claude install` or `claude update` is fetching the Claude Code binary and retries don't recover it.

```text
The connection dropped while downloading the update (attempt 3/3: aborted). Check your network — proxies sometimes cut off large downloads.
```

The parentheses give the attempt that failed and the underlying network error. From `claude update`, the message comes after `Failed to install native update`.